building-flows is the skill in the Celigo plugin for Claude that deals with building Celigo flows. A flow, in Celigo's terms, is a pipeline that carries data from source systems to destination systems, running either on a schedule or in response to events. Scheduling, chaining and error management are among the topics the skill covers, according to the plugin's Claude marketplace listing.